`status: "running"` is a value that a `tool_result` block can carry when async tools are in use. Async tools are an optional feature of the Claude API intended for slow custom tools. The block still goes in the user message that follows Claude's tool call, and the tool's actual output is sent in later messages.

```json
{
  "type": "tool_result",
  "tool_use_id": "toolu_02",
  "status": "running"
}
```

The snippet highlights only the identifying fields and the status.